Customers of a pet-boarding kennel ask the assistant about free runs for the weekend, and the availability function's log stays empty. The developer declared the tool on the agent but expected the platform to call the function, as the Claude Agent SDK had done for `@tool` functions.

Claude Managed Agents (beta) leaves that dispatch to the client. Whenever the stream delivers an `agent.custom_tool_use` event, your Python code calls the function with `event.input` and returns the output in a `user.custom_tool_result` event:

```python
for event in stream:
    if event.type == "agent.custom_tool_use":
        result = check_kennels(**event.input)
        client.beta.sessions.events.send(
            session.id,
            events=[
                {
                    "type": "user.custom_tool_result",
                    "custom_tool_use_id": event.id,
                    "content": [{"type": "text", "text": result}],
                }
            ],
        )
```

The `custom_tool_use_id` field takes the `id` of the requesting event, and the result travels as a text block inside `content`.